The running summary DIR/summary.md is overwritten with DIR/round{r}_summary.md both when round r proceeds to its workers and when the judge's conclusion is accepted. In the first case, n query files named DIR/round{r}_q1.md up to DIR/round{r}_q{n}.md go out, and a floor f sets the minimum number that may return answered or partial. In the second, the loop of rounds stops and the proof tail begins. The ledger.py script of `/math-proof:siege`, in the math-proof plugin for Claude Code, signals these outcomes with the verdicts `WAVE n FLOOR f` and `CONCLUDE`.